Claude has no means of running a developer's code, so a call to a tool that lives in the application has to travel out and back. Claude requests the operation, the application performs it and returns the outcome, and Claude carries on from there. On the Claude API, both user-defined tools and Anthropic-schema tools like `text_editor` work this way. Repeating these round trips is the application's job, and the pattern is called the agentic loop.